A pharmacologist doubts one figure in a trial forecast and wants to find both the answer it came from and the record of its numbers being checked. The forecast came from Clinical Trial Forecast, a Claude Science skill whose Research phase answers questions from the person's files and re-derives the key numbers.

Research answers in this skill follow a fixed naming pattern in the project folder. Each answer is stored as research/iterNN/qNN.json and also as qNN.md, a Markdown file. The number check is saved beside the JSON answer as qNN.check.json.

```
research/iterNN/qNN.json
qNN.check.json
qNN.md
```

This is the run's own layout, which applies where a prompt's file layout differs from it. The pharmacologist finds the qNN.json file for the question that concerns her, then opens the qNN.check.json file next to it to see the number check.